The comparison between workflows and agents gets its own lesson near the end of Claude Academy's course "Claude with Google Cloud's Vertex AI." Leading up to it, learners work through parallelization workflows, chaining workflows and routing workflows, and then study agents and tools and environment inspection. These lessons form the course's eighth module, named "Agents and workflows."